Every time a researcher opens his citation panel, he wants to start typing in the search box without tabbing past other controls first. He wrote the panel as a Claude Code mod, a plugin whose JavaScript draws its own interface.

The `autoFocus` prop chooses which control has the focus when a mod's pane opens. He adds it to the field:

```javascript
Input({
  key: 'search',
  label: 'Search',
  value: '',
  autoFocus: true,
  onSubmit: async (value) => {
    query = value
    $.ui.invalidate('ui.render')
  },
})
```

The prop accepts only `true`, so he omits it on the other controls and doesn't write `autoFocus: false`. The pane itself also needs keyboard focus before it receives his typing.

In the VS Code extension, `autoFocus` does nothing. The control draws as if the prop had been left out, and he doesn't need to change his code for that app.